The remediate skill belongs to the Griffin31 plugin in the Claude marketplace. It remediates Griffin31 recommendations in the customer's Microsoft admin portals, and it does so one approved change at a time. According to its description, the skill is for cases where the engineer asks to fix, apply or remediate one or more recommendation keys.